**Prompt chaining and the two jobs it still does**

Prompt chaining is the practice of breaking one task into sequential calls to the Claude API. It is needed less than one might expect: adaptive thinking and subagent orchestration (Claude delegating work to specialized subagents) let current models, such as Claude 4.6 and later, handle most multistep reasoning internally. Two situations still justify an explicit chain. One is a need to inspect intermediate outputs. The other is a need to enforce a specific pipeline structure.